**Letting one action through in auto mode**

Sometimes Claude Code's server-side classifier stops a call with a broad policy label such as `[Destructive or Unwanted Actions]`, and you want that one call to go ahead without permitting it in the future. Say so to Claude in specific terms. A message like "overwrite `data/seed.json`" states what to do and which file it applies to, which gives the auto mode classifier the context for that single call. Routine actions belong in `autoMode.allow` instead.